"I've been waiting for my package for over two weeks now," writes a customer of an online plant nursery. There is no question in the message, and the developer's ticket router, built on the Claude API with `claude-haiku-5-5`, has no guidance for such cases.

This is an implicit request: customers often express needs indirectly, and this one might be asking for order status. The solution is in the classification prompt. Provide Claude with some real customer examples of indirect requests, each paired with its underlying intent, the category that captures what the customer wants. The nursery's developer could include the package message labeled as order status.

For particularly nuanced intents, also say in the prompt what sets each one apart. If order status and refund requests look alike in the nursery's tickets, a stated difference lets Claude apply the same distinction to other tickets.